A Claude Code status line script file, such as `~/.claude/statusline.sh`, can be edited during a session. The status line is the bar at the bottom of the interface that displays the script's output. Your edits appear the next time an update trigger re-runs the script, for instance when a new assistant message arrives or the permission mode changes.